**My travel agent asks Claude to reformat dates. Is that bad?**

*From someone building a first agent:* In my Claude API trip planner, Claude converts dates to another format, looks up an airport by its code, and adds up the fares. It works. Is there any reason to change it?

*Answer:* Speed is the reason. In a multi-turn agent every model call pays its own time to first token, and none of those three steps needs a model. Converting a format, looking something up by key and doing arithmetic are all jobs that application code can do itself. Handle them in your own code, and keep Claude's calls for the steps that need its reasoning, such as choosing between itineraries.